`AgentDefinition` describes a sub-agent in the Claude Agent SDK for Python, meaning a worker that the main (orchestrating) agent can delegate to. It takes four fields. `description` says when the orchestrator should use this sub-agent. `prompt` is the sub-agent's system prompt. `tools` is its tool allowlist. `model` is an optional override, for example `"haiku"` for a cheap and fast worker.

```python
AgentDefinition(
    description="Gathers raw information about a company...",
    prompt="You are a thorough research analyst...",
    tools=[...research tools...],   # placeholder for tool names
    model="haiku",
)
```